When a Claude API workload averages one request per prompt-cache lifetime, so that the request rate multiplied by the time to live (TTL) equals 1, the approximate hit rate is `1 - e^(-1)`, about 63%. That value comes from `1 - e^(-lambda·TTL)`, in which lambda is the number of requests per second. The formula suits the case where total volume is known but timestamps are not, and it rests on treating requests as Poisson arrivals.